# Browser support in the Zoom Video SDK for Web: a comparison

The Zoom Video SDK for Web is Zoom's toolkit for building customized video applications that run in a browser. The Video SDK web reference in the partner-built Zoom plugin for Claude (anthropics/knowledge-work-plugins) compares four browsers across four features. A number followed by a plus sign means that version and later.

| Feature | Chrome | Firefox | Safari | Edge |
|---|---|---|---|---|
| Video | 80+ | 75+ | 14+ | 80+ |
| Audio | 80+ | 75+ | 14+ | 80+ |
| Screen share | 80+ | 75+ | 15+ (warning) | 80+ |
| Virtual background | 80+ | 90+ | Not supported | 80+ |

**Chrome and Edge** have identical entries. Version 80 is the threshold for video, audio, screen sharing and virtual background alike.

**Firefox** has two thresholds. Video, audio and screen sharing are listed from version 75, while virtual background needs version 90 or later. A Firefox release between those two numbers therefore meets the listed minimum for the first three features and falls short for virtual background.

**Safari** differs most from the other three browsers. Video and audio are listed as supported from version 14. Screen sharing carries a warning mark at 15+, and the reference's Safari notes add that screen sharing requires macOS 15+. Virtual background is not supported on Safari, which the table and the Safari notes both state.

Read by feature instead of by browser, the table shows video and audio available on all four browsers, screen sharing fully marked as supported on three with a caution on Safari, and virtual background available only on Chrome, Firefox and Edge.